**Decision guide: picking a latency target for a Claude API agent**

An agent built on the Claude API has to be accurate as well as fast, so decide what "good enough" means before tuning anything. That takes two numbers: an accuracy floor and a wait to beat. Both depend on your product, your users and your tolerance for errors.

The Claude Cookbook's latency optimization guide (November 2, 2026) works this out for Acme, a fictional insurer that runs one agent in two products. Acme tolerates one wrong answer in twenty, so at least 95% of tasks must be correct. The latency metric differs by product. Time to first token (TTFT) is the wait for any response, and time to last token (TTLT) is the wait for the whole response.

| If the product is like | Optimize | Reason | Baseline to beat |
|---|---|---|---|
| The voice phone line | p90 TTFT | Long silences aren't tolerable | 0.70s |
| The chat agent | p50 TTLT | Longer sessions are acceptable on hard cases | 6.1s per task |

Those baselines came from Claude Opus 5.5 at medium effort with no latency levers, on 154 insurance tasks with simulated tools. It got 99.0% correct, with 0.56s p50 to the first visible token, 11.3s p90 per task, 3.5 calls, 861 output tokens and about $0.25 per task. Acme's targets are an example, and yours may differ.

With targets fixed, input size is a simple lever to try, because latency depends on how many tokens the model processes:

- **Some input is unnecessary:** send fewer tokens.
- **All input is necessary:** store it server-side with prompt caching or message threads, so it isn't reprocessed or resent on every call.